Dana started last week as a warehouse operations planner. She sees coworkers asking Claude questions in the team's Slack channel, but she has never signed up for Claude and worries that she needs an account first, or that a request would be charged to her.

Her coworkers are using Claude Tag, which is Claude working in a Slack workspace. By default, a person doesn't need a Claude account to tag Claude in a channel, and work done in a channel bills to the organization. Dana can mention `@Claude` with her task in the channel, and Claude carries it out in that thread.

There is one exception to the default. An admin can restrict who can invoke Claude, so whether Dana can use it depends on whether her admin has set a restriction that leaves her out.